A subtask, in the Canopy build plan from Anthropic's archived riv2025-long-horizon-coding-agent-demo repository, is a breakdown of a parent issue. The parent it links to is a story, a task or a bug. Completion works in a simple checkbox style, and a subtask contributes to the progress of its parent. Nesting stops at this level, because the plan allows no sub-tasks of sub-tasks.